A dentist named Dr. Okafor hears from some patients that they found the practice on their iPhone's map app, while others mention Google or an AI assistant. He would like Claude to work from current information about all of these places, so he is looking for something that supplies it.

The Local Falcon plugin in the Claude marketplace addresses this. According to its listing, Local Falcon gives Claude access to real-time local search data across Google Maps, Apple Maps, and AI search platforms. Those three named areas match the places his patients describe, and "real-time" is the listing's own word for the data. Dr. Okafor can connect it from the page at claude.com/marketplace/plugins/local-falcon, which has an "Add to Claude" link.